**Q: How does the demand-intake skill decide how tough the letter sounds and whose name goes on it?**

It has Claude ask the user. In the posture step of the demand-intake skill, part of the litigation-legal plugin in Anthropic's claude-for-legal repository, the tone options are measured, assertive or aggressive. The choice depends on the relationship, the amount at stake and whether litigation is likely. For the signer, the options offered are the user, the client, the GC (general counsel), or instructed solicitor/counsel. The skill's instruction is "Don't assume." It also tells Claude to read any prior demand correspondence in the matter file, because that correspondence establishes the register.